**We moved our prompt cache from the 5-minute lifetime to the 1-hour one. Will that change how fast our Priority Tier input allowance is used?**

Yes, on writes. The Claude API counts each token written to the cache with a 1-hour TTL (time to live) as 2.00 tokens of Priority Tier input capacity, against 1.25 tokens with a 5-minute TTL. Writing 4,000 tokens now costs 8,000 tokens of capacity instead of 5,000. Each token read from the cache counts as 0.1 tokens, so reading those 4,000 back uses 400. These are Priority Tier capacity counts; the price of a cache read differs by model. They apply to organizations with an existing commitment, as service tiers are legacy and new commitments aren't sold.